Someone on Claude's Free plan can type "Build an interactive dashboard that lets me input monthly expenses and see a breakdown" and receive an interactive dashboard in the conversation. The same holds for weekly trackers, process flowcharts, interactive pages and working code, whichever plan the person has. Claude Design, Claude Slides and Claude Docs, which cover designs, decks and docs on paid plans, aren't needed for this kind of work. Claude delivers each of these items as an artifact, an output shown in its own window beside the chat.